A hobbyist building a home-automation dashboard with Claude Code on an Ultra plan is curious how long Anthropic holds on to his data. A friend told him five years, a forum post said a month, and he cannot tell which is right.

Both figures are real, and one setting decides between them. For consumer users on Free, Pro, Max, and Ultra plans, Anthropic retains Claude Code data for 5 years when the user allows data use for model improvement, a period that supports model development and safety improvements. Users who don't allow that use have a 30-day retention period. To see which applies to him, he opens claude.ai/settings/data-privacy-controls and checks his choice. Privacy settings there can be changed at any time.